A company that wants modeled versions of its users, each trained on the company's own data to think, decide and respond as that individual actually would, is the audience for a product calling these models digital twins. That description comes from the listing of august, a connector in the Claude plugin marketplace whose tagline reads "Understand your users with august Digital Twins".